Showing several products in one video, keeping a voice continuous across segments, and pointing at a reference with `@Image1` each rest on a feature that the QuickDesign skill relies on. Multi-product work uses `--reference-image` repeated, and multi-segment voice continuity uses `--reference-audio`. According to the skill, choosing Seedance 2.0 Image-to-Video (`seedance-2.0-i2v`) silently gives up all three of these, while the model that preserves them is the reference-to-video one, `seedance-2.0-r2v`.